Two actions restore a Claude Enterprise MCP tunnel install whose requests stopped working the moment its certificate authority (CA) was withdrawn: an Owner can add that CA again, or you can replace it. Until one of them happens, requests keep failing. This is the effect of revoking a CA that is still in use. It begins with no delay and reaches any install relying on that CA, which makes it the main risk during cleanup after a domain or ID correction.